**I'm putting together a budget for a big offline job on Claude Mythos 5.1. What are the token rates, and is there any way to pay less?**

The base price of Claude Mythos 5.1 is $10 per million input tokens and $50 per million output tokens. Sending the work through the Batch API cuts both figures by 50%, which comes to $5 for input and $25 for output per million tokens. As an example, a job with 10 million input tokens and 2 million output tokens costs $200 at base rates ($100 plus $100) and $100 through the Batch API. The discount covers output as well as input.